**When copying a long conversation drops messages**

Copying a lengthy conversation in Claude Code on the web can leave some messages out. Version 2.1.348, dated December 15, 2026, responded to that case in some Remote Control and cloud sessions by offering an extra control when the gap occurred. That control is a button labeled Copy conversation.